An assistant controller inherits two jobs when a colleague leaves: keeping the monthly close on schedule, and supporting the testing of internal controls. He is unsure which close tasks must wait for others, and how a failed control should be classified.

Anthropic's Finance & Accounting plugin, built primarily for Cowork and also working in Claude Code, includes a skill for each job. The `close-management` skill covers the month-end close checklist, task sequencing, dependencies, status tracking and common close activities by day. Sequencing and dependencies bear on his first question. The `audit-support` skill covers SOX 404 control testing methodology, sample selection, documentation standards and deficiency classification, which bears on his second. The plugin does not provide audit advice, so qualified financial professionals should review its outputs before they go into audit documentation.